**Which Claude Code habit to adopt first**

A developer with time to change just one thing about how they work in Claude Code should make sure that Claude can check the results it produces. Anthropic's Claude Code team calls this practice verification. Although the team also recommends patterns such as parallel sessions and planning before building, it places verification above all of them in impact.